# Case walkthrough: from a permission error to a passing check

An admin has just connected a Google Cloud identity to Claude Tag, leaving the service account field empty so that Claude acts as the federated identity itself. She enabled Data Access audit logs for Cloud Storage beforehand. In a Slack channel where the connection applies, she opens a new thread and asks `@Claude` to run exactly this command, report the HTTP status code, and paste the contents of `/tmp/resp.txt`:

```text
curl -sS -o /tmp/resp.txt -w '%{http_code}' https://storage.googleapis.com/storage/v1/b/example-reports
```

Her bucket happens to be called `example-reports`. Anyone else would substitute a bucket that their identity can read.

Claude reports a permission error on the API call. Such an error points to a role grant that is missing or too narrow, or to a VPC Service Controls perimeter that refused the call. Her projects aren't inside a perimeter, so she turns to IAM.

The request fetches bucket metadata, which has two requirements. `storage.googleapis.com` must appear under the connection's **Allowed hosts**, and it does. The identity must also hold `storage.buckets.get` on the bucket, and her grant lacks that permission. She corrects the grant and asks Claude to run the check again.

This time the status is 200, and the JSON in `/tmp/resp.txt` has `kind` set to `storage#bucket`. That result means the token exchange worked and the API call worked.

She then opens the Cloud Storage audit log entry. It lists the caller as the federated identity with the full subject of the agent, which is Claude's identity in that channel. Had the connection named a service account, the entry would have shown the service account as the caller.